**Tried `skills.store` on all our servers, then deleted it. Self-hosted Claude Managed Agents. Clean slate for going back to 0.18.0?**

Deleting the setting doesn't reset anything. Once every server in the deployment has had `skills.store` at the same time, releases 0.18.0 and earlier refuse the database, and they keep refusing it after the setting is gone. A redeploy, which needs the old release to accept the migrated database, won't work in that state. The remaining method is to restore your database backup, at the cost of everything written since that backup started. A refusal leaves the database unchanged, so an attempted redeploy doesn't take the restore away from you.